In the plugin-dev toolkit's comparison of MCP (Model Context Protocol) server types for Claude Code plugins, each type has its own authentication and reconnection entry. stdio (standard input/output) authenticates through environment variables and reconnects by process respawn. SSE (Server-Sent Events) authenticates through OAuth or headers and reconnects automatically. HTTP authenticates through headers, and reconnection is not applicable to it. WebSocket authenticates through headers and reconnects automatically.